**A refusal with no reason attached**

Mateo runs IT for a chain of climbing gyms that uses Claude to draft staff rosters. In Anthropic's Verification Portal, his Azure subscription passed verification, and then the screen said only "This subscription couldn't be linked". He is tempted to wipe the Azure configuration and rebuild it from scratch.

Rebuilding addresses the wrong thing. The portal verified access, so the setup in Azure should be left untouched.

For this message, the action is to contact the Anthropic account team and give them the subscription ID. Unlike the other messages for a verified but unlinked subscription, this one has no step to try first, such as deploying a model or linking once more.

A company whose own customers use Claude through its product also goes to the account team, and doesn't link again.